A researcher uses the Terminal app that came with her Mac. In the Claude Code CLI, Option+P won't switch models, even though she accepted the setup prompt at first launch.

Apple Terminal has to send Option as a modifier for Claude Code's Option-key shortcuts to work. She opens Settings → Profiles → Keyboard and checks "Use Option as Meta Key". Meta is the old Unix name for the key labeled Option or Alt.

The automatic route has a version limit. Claude Code's `/terminal-setup` command and the first-run terminal setup prompt enable this setting only on macOS 26 and earlier, so on a later macOS release she ticks the box herself.

Both automatic routes also turn off her profile's audible bell; `/terminal-setup` leaves the bell alone in screen reader mode. The bell can be restored under Settings → Profiles → Advanced → "Audible bell".